The **CloudFormation** option in the **Create in AWS** step of the Claude Console's **Connect storage** dialog downloads a template, which you need even when you build an Enterprise Frontier Safeguards (beta) bucket on Amazon S3 with your own tooling. Copy every setting from it, because **Test setup**, the dialog's check, compares parts of your setup against it. Replace the `${…}` placeholders with your own values, and use `aws` for the partition. Then select **Your own tooling** in the same step and note the external ID and the role ARNs.